**Our CI config sets `CLAUDE_TEST_POOL_ID` for the Claude Code self-hosted environment test script. Is that still the right variable, and where does the value come from?**

`CLAUDE_TEST_POOL_ID` is the legacy spelling; the current name is `CLAUDE_TEST_ENVIRONMENT_ID`. The example end-to-end script falls back to the old variable when the new one is unset or empty:

```bash
: "${CLAUDE_TEST_ENVIRONMENT_ID:=${CLAUDE_TEST_POOL_ID:-}}"
```

The value is your test environment's ID, which has the form `ccpool_...`. You can read it in the environment's detail dialog on the admin page, or take it from the response of the create-environment call if CI creates environments programmatically. For this script, the ID must name an environment served by a runner on the same host. Self-hosted environments are in public beta on Team and Enterprise plans.